**Dynamic workflows under the HIPAA configuration**

Dynamic workflows run many subagents from a script. In a Claude Enterprise organization with the HIPAA configuration applied, the setting that brings local Claude Code and Cowork sessions under Anthropic's Business Associate Agreement (BAA), dynamic workflows are covered, so members can use them to process protected health information (PHI). They are off by default, however, and members cannot use them until an Owner turns them on in Organization settings > Claude Code.